**My OAuth library adds `scope` to every token request, refreshes included. Harmless with Claude's linked billing?**

It breaks refreshes. In Claude Platform OAuth (beta), a refresh of a billing connection, one approved with the `billing:attribution` scope, must not send a `scope` parameter, and doing so returns `invalid_scope`. Send only `grant_type` set to `refresh_token`, the `refresh_token`, and your client authentication parameters.

If you still see `invalid_scope` after removing the parameter, there are two other causes. One is asking for a scope that isn't allowed for your app. The other is that `billing:attribution` was removed from your app. In that last case, a code exchange also uses up the authorization code, so the same code can't be exchanged again.